**Q: I'm new to Claude Code. I unzipped the single-cell RNA QC skill into my skills folder, but nothing visibly happened. How can I tell whether it was picked up?**

Start Claude Code and run this command:

```
/skills
```

Then look for single-cell-rna-qc in the list. That is the check for this installation: the skill, which gives Claude the ability to do quality control on single-cell RNA-seq data, should be listed there by that name. If you don't see it, compare your files with the expected location. The ZIP should be unzipped into a folder named `single-cell-rna-qc` inside `~/.claude/skills/`, so that its SKILL.md file is at `~/.claude/skills/single-cell-rna-qc/SKILL.md`.